**The "RAG and Agentic Search" module**

"RAG and Agentic Search" is a module of the Claude Academy course "Building with the Claude API," placed after the quiz on tool use with Claude. RAG stands for Retrieval Augmented Generation. Its seven lessons are Introducing Retrieval Augmented Generation, Text chunking strategies, Text embeddings, The full RAG flow, Implementing the RAG flow, BM25 lexical search, and A Multi-Index RAG pipeline.